**Q: My Claude desk pet suddenly started bouncing around in confetti. A friend says that's tied to token count. Is she right?**

She is. In Anthropic's claude-desktop-buddy repository, confetti and bouncing are the animation for the `celebrate` state of the example ESP32 desk pet. The trigger for `celebrate` is a level up, and the pet levels up every 50K tokens. It is one of seven states, along with `sleep`, `idle`, `busy`, `attention`, `dizzy` and `heart`. If you use a custom GIF character instead of an ASCII pet, the `states` object in the character pack's `manifest.json` names the clip for this state:

```json
"celebrate": "celebrate.gif"
```